Error handling that looks only at the status code cannot tell two failures apart when writing text documents (memories) to a Claude Managed Agents (beta) memory store, because both arrive as `409`. One happens on update, when a `content_sha256` precondition, a check on the content hash, fails to match; its name is `memory_precondition_failed_error`. The other happens on create, when another memory already sits at the chosen path; that one is `memory_path_conflict_error`, and it includes `conflicting_memory_id`.